**Q: I've run payables for years, and held-back amounts are easy to forget. I gather Anthropic's ap-processor skill keeps a disputed balance on the aging instead of dropping it from view. True?**

True. For short pays, where the owner pays only part of a bill, and for disputes, the ap-processor skill in Anthropic's Small Business plugin tells Claude to keep the disputed balance visible in aging, the view of unpaid amounts by how old they are. The stated purpose is "so it does not quietly age into a collections call."

This works alongside another rule. Bills in active dispute are excluded automatically from a proposed payment run, and Claude is told to say what was excluded and why.